**Sessions and cost totals in the Claude Agent SDK**

A session in the Claude Agent SDK is a series of `query()` calls linked by a session ID through the `resume` option. Sessions change the scope of reported cost. The results of a resumed call report the session's whole spend, including earlier calls, not just what that call used. By contrast, each result from an independent `query()` call reflects only the cost of that one call. The rule is the same in TypeScript and Python.